A merchandiser at an outdoor gear shop faces a seasonal cleanup in Contentful: new product pages to add, old ones to retire and outdated photos to remove. He wants to know whether this sort of work is covered when managing content from Claude.

The Contentful MCP plugin in the Claude marketplace lists tools for both entries and assets. For entries they include create_entry, append_entry_field, archive_entry and delete_entry. On the asset side the list includes archive_asset, delete_asset and create_upload_session.

Whether he can use them depends on setup. The Contentful Remote MCP App must be installed in the environment first, and space admins control exactly which tools are available to AI clients. If his admin has restricted access to read-only queries, he needs to ask for the relevant write tools to be toggled on.